The treasurer of a small citizens' group knows the group cannot afford consultants and cannot spare months of evenings reading archives, yet it needs solid research and permit paperwork. Anthropic's case study on the Tahoe Lead Removal Project addresses both time and money. It says the group built a comprehensive research foundation with Claude in weeks. It also says that rapidly analyzing the historical Bell Systems documents and preparing comprehensive permit applications was work that would have taken months manually and would have been prohibitively expensive to hire professionals for. These are the case study's claims about the campaign to remove lead cables from Lake Tahoe, which AT&T completed in November 2024.